**How do I consume events from the streaming tool runner in Go?**

I've written `for stream.Next()` loops for plain Claude streams and figured the tool runner would be read the same way. Is it?

**Answer:** The pattern differs. The beta streaming tool runner in the Anthropic Go SDK, which builds each message and executes its tool calls, is consumed with two nested `range` loops:

```go
runner := client.Beta.Messages.NewToolRunnerStreaming(tools, anthropic.BetaToolRunnerParams{BetaMessageNewParams: params, MaxIterations: 5})
for events, err := range runner.AllStreaming(ctx) {
    if err != nil { log.Fatal(err) }
    for event, err := range events {
        if err != nil { log.Fatal(err) }
        fmt.Print(event.Delta.Text)
    }
}
```

The outer loop ranges over `runner.AllStreaming(ctx)` and gives you `events`, and the inner loop ranges over `events` to get each `event`. Both levels yield an `err`, so check both. Here `tools` is a `[]anthropic.BetaTool` and `params` is a `BetaMessageNewParams`.